Amara is an Owner in her startup's Claude organization, but the CTO alone owns the GitHub organization. She wants Claude Tag to work on their repositories and has started drafting a long email explaining what the CTO must do.

Her role covers only half of the requirement. The person who completes the link must be both an owner of the GitHub organization and an Owner in the Claude organization. Amara doesn't need to write the request herself. In the **GitHub** section of **Organization settings > Git providers** (`claude.ai/admin-settings/source-control`), she clicks the **Not the GitHub owner? Send instructions** link. In the dialog that opens, **Copy message** copies a request she can send to a GitHub organization owner. If the CTO is the one who completes the link, he also has to be an Owner in the Claude organization.